**I've turned on auto-resume in my Ruby client, but `parsed_output` still comes back `nil` sometimes. I thought the middleware guaranteed a finished answer?**

It doesn't guarantee one. `BetaAutoResumeMiddleware` (beta) in the Anthropic Ruby SDK continues turns that stop early, but the API does not resume every request, for example one with a small `max_tokens`.

When a block was cut off and the turn was not resumed, that block is in `incomplete_content` and is absent from `content`. Since `parsed_output`, the accessor for a structured output, reads only `content`, it is `nil` for an answer that is still cut off, unless a complete text block comes just before it. Look in `incomplete_content` for the partial block.

A failure behaves differently: if a request that resumes the turn fails, the call raises that request's error.